Seven ordered steps take a developer from a failed Zoom REST API response to a diagnosis. The first three read the response itself: the HTTP status code, then the error message, then the Zoom error code. The fourth verifies authentication and the fifth checks rate limits. Testing with Postman comes sixth, and a look at Zoom's status page comes last. This sequence is the quick diagnostic checklist in the common-errors reference of the partner-built Zoom plugin's rest-api skill, in anthropics/knowledge-work-plugins.